**Q: How does my C# code find out when a Zoom session's status changes if the SDK is native C++?**

Through a managed event. The example C++/CLI wrapper class `ZoomSDKManager`, shown in the Zoom plugin's SDK wrappers guide in Anthropic's knowledge-work-plugins repository, declares a delegate with a status string and a message string, then exposes an event of that type to C#. A bridge method, `OnSessionStatusChanged`, raises the event on behalf of native callbacks:

```cpp
public delegate void SessionStatusChangedHandler(String^ status, String^ message);

// inside ZoomSDKManager
event SessionStatusChangedHandler^ SessionStatusChanged;

void OnSessionStatusChanged(String^ status, String^ message) {
    SessionStatusChanged(status, message);
}
```

C# code subscribes to `SessionStatusChanged`, as the guide's WPF example does with `_sdk.SessionStatusChanged += OnSessionStatusChanged;`.